**Four configuration recipes for Anthropic Sandbox Runtime compared**

Anthropic Sandbox Runtime (`srt`) confines a process's network and filesystem access at the OS level, without a container. Its README gives four starting configurations, which differ in what they leave open.

| Recipe | Network | Reads | Writes |
|---|---|---|---|
| Restrict only the network (macOS) | `network.default: "deny"`, `github.com` allowed | `denyRead` empty | top-level `"default": "allow"`, `~/.aws` in `denyWrite` |
| Allow GitHub access | `github.com`, `*.github.com`, `lfs.github.com`, `api.github.com` | `denyRead` empty | `allowWrite: ["."]` |
| Restrict to specific directories | `allowedDomains` empty | `~/.ssh` denied | `.`, `src/`, `test/` allowed; `.env`, `secrets/` denied |
| Workspace only | `allowedDomains` empty | `/Users` denied, `.` re-allowed | `allowWrite: ["."]` |

The network-only recipe is the loosest on files and is available on macOS alone. It keeps a command from reaching unlisted hosts, but it does not stop the command from writing a file that later runs outside the sandbox, such as a shell startup file.

The GitHub recipe names four entries in `allowedDomains`, which the README describes as all the necessary endpoints.

The last two recipes allow no domains and differ mainly in reads. Restricting to specific directories hides one location, `~/.ssh`. The workspace-only recipe hides the whole tree of home directories and then reopens the working directory:

```json
{
  "network": {
    "allowedDomains": [],
    "deniedDomains": []
  },
  "filesystem": {
    "denyRead": ["/Users"],
    "allowRead": ["."],
    "allowWrite": ["."],
    "denyWrite": []
  }
}
```

On Linux, `/home` takes the place of `/Users`. System paths such as `/usr` and `/lib` stay readable under this configuration.